The Builder stage at Code with Claude: Extended San Francisco, Anthropic's May 7, 2026 event, was billed as showing working demos, real code and the techniques behind each. Anthropic's premise for the stage was that shipping real software no longer takes a CS degree or an engineering team. What it takes, in Anthropic's view, is a problem you understand and the will to solve it.